A developer who wants to start a coding task from a phone, and to reach their local dev environment or files while doing so, can pass the task along to the Claude Code CLI (command-line interface). In Anthropic's Claude app on mobile, the feature that does this is named Remote Control.